The math reference of the `k12-check-for-understanding` skill (anthropics/k12-teacher-skills) tells Claude to read a standard's aspect of rigor from the standard's own verbs. *Understand*, *explain* and *represent* mean conceptual. *Fluently*, *compute* and *solve* mean procedural. *Use … to solve real-world problems* means application. A standard that spans two aspects is Mixed, and Claude says which item covers which. The label goes in the meta block, the summary rows describing the check, and it drives item format, representation and what a good distractor (wrong answer choice) looks like.